"Roll out to everyone" is the fourth and final stage of moving an organization to unified Claude, which brings chat and Cowork into one experience. Claude Academy describes two actions for it: tell people what changes, and give them a first task. The stage comes after "Set up and pilot" and completes the path that Enterprise Owners, admins and security teams follow to full rollout.